**I'd like to see how much each connector gets used day by day, and ideally whether that's happening in Claude.ai, Claude Code or Cowork. Which types in the Claude API's beta organization analytics should I look at?**

Start with `BetaAnalyticsConnectorActivity`, which in the beta organization Analytics API holds per-connector activity data for a given day. For the product view, separate types give activity metrics for a single connector on a given day:

- `BetaAnalyticsConnectorChatMetrics` covers Claude.ai.
- `BetaAnalyticsConnectorClaudeCodeMetrics` covers Claude Code.
- `BetaAnalyticsConnectorCoworkMetrics` covers Cowork.

All of these share the same scope of one connector and one day, and the three product types differ in which product's activity they describe.